An account manager has a customer stuck because the web app can't handle one kind of business document, and the request has been waiting in the backlog.

The Claude Tag guide for startups (November 13, 2026) reports such a case at Orderful, an EDI platform that connects companies with their trading partners through an API or the browser. The 753 document type wasn't supported in its web app, the request had sat in the backlog, and shipments for one large retailer were delayed.

When an account manager followed up in Slack, the PM wrote: "@Claude, you should build one." Claude asked for real examples so it could build to the actual format, then opened a draft pull request (PR) adding 753 support. The next morning it filed a ticket and opened a second PR for the accompanying 754, the retailer's response. Both were in production about two days after the Slack exchange.